To make a computer with Claude Code managed settings follow the Enterprise Admin Console, an administrator first turns on sign-in from Claude Code and then opens **Organization settings > Organization and access**. The value to copy is **Organization ID**, and **Parent organization ID** is the wrong one. Pilot developers' computers should receive the updated settings before others do. The ID goes in as a single string, `{"forceLoginOrgUUID": "xxxxxxxx-xxxx-xxxx-xxxx-xxxxxxxxxxxx"}`, or as a list when another organization is already named there:

```json
{
  "forceLoginOrgUUID": ["other-id", "your-id"]
}
```